Infor M3 connects to the Claude for Manufacturing plugin through the company's own Infor M3 MCP server. The user adds that server as a custom connector in Claude's connector settings, entering the server address that the company's Infor administrator provides. The plugin only reads from it. These steps come from the setup table in the plugin's `known-systems.md` reference, where Infor M3 is one of four supported connectors.